"Using LLMs to secure source code," Anthropic's guide of May 27, 2026, says a vulnerability-scanning sandbox must be faithful enough to production, and it names two ways to miss. Excluding dependencies, such as a queue or datastore, can lead to under-reporting bugs that may exist in production. Ignoring production defenses, such as a web application firewall (WAF) or an auth gateway, leads the model to report unexploitable findings that the production environment already mitigates.